**How much context a gateway terminal session gets**

Lucía is refactoring a large billing codebase in her terminal and wants to know how far a session can grow before Claude Code compacts it. She signs in to her company's Claude apps gateway with `/login`.

Terminal sessions signed in this way use the 1M context window for Opus 4.7 and later, Sonnet 5 and later, Haiku 5.5, and the Fable models. They don't run to the full window by default. Sessions compact near the auto-compact window tuned for the model, and on these models that window is 400K tokens.

So on Opus 4.7, Lucía should expect compaction near 400K tokens unless her administrator's policy changes the setting. These defaults depend on the client version: a machine running Claude Code before v2.1.334 needs an update to get them.